**Getting automatic connection handling in the Python Agent SDK**

A Python program that talks to Claude through the Agent SDK (`claude-agent-sdk`) can have its connection managed for it instead of handling it by hand. The way to get this is to open the client in an `async with` block, because `ClaudeSDKClient` works as an async context manager. Send the prompt with `query()`, loop over `receive_response()` with `async for`, and launch the coroutine with `asyncio.run(main())`.

```python
import asyncio
from claude_agent_sdk import ClaudeSDKClient


async def main():
    async with ClaudeSDKClient() as client:
        await client.query("Hello Claude")
        async for message in client.receive_response():
            print(message)


asyncio.run(main())
```